Hannah is building an appointment tool for a bicycle repair shop. She declared a strict date format for its input and wonders why her server still receives well-formed dates for days that have already passed.

Model Context Protocol (MCP) proposal SEP-1303 (created 2025-08-05, Final) describes this limit. A tool's input JSON schema, the description of the arguments the tool expects, can state a format rule such as a dd/mm/yyyy regex. It cannot express a programmatic check such as "the date must be in the future". A syntactically correct date can pass JSON schema validation and still fail the server's own check.

Hannah needs to keep the check in server code and report a failure as a Tool Execution Error, meaning a tool result with `isError: true`, so the model sees the reason. SEP-1303 records the design as accepted, and the current MCP specification is authoritative.